**Who made the AI Fluency for K-12 Educators course on Claude Academy? Anthropic alone?**

No, two organizations made it. AI Fluency for K-12 Educators, a course on Claude Academy, is the result of a partnership between Anthropic and Teach For America. Teach For America is a leadership development organization whose mission is to find, develop, and support extraordinary leaders to transform education and expand opportunity for all children. Its part in the course was central: it supplied real classroom examples, brought pedagogical expertise to the material, and piloted the exercises directly with teachers. If a colleague asks where the course came from, the accurate answer names both Anthropic and Teach For America.